Re-enabling a disabled encryption key doesn't always clear errors at once. For a few minutes afterward, a Claude Messages API request in a workspace that uses the customer-managed key can still return a `cmek_key` error. Establish that the repair worked by validating the key again through the Admin API and by retesting every workspace that has it. Waiting for organization webhooks (beta) to announce the recovery is unreliable, since `external_key.recovered` might never be delivered.